Moving between Claude Models on Google Cloud (Anthropic managed) and Claude Models on Google Cloud (Google managed) works in both directions. Each destination has its own steps, so follow the ones for the offering you are moving to. A third starting point exists: calls to `api.anthropic.com` with an API key, from an existing Anthropic organization, can move to the Anthropic managed offering.